The `journal-entry-prep` skill in Anthropic's Finance & Accounting plugin defines a missing intercompany elimination as an entry between entities that has no corresponding elimination. Its definition of capitalization errors covers two directions: expenses that should be capitalized, and capitalized items that should be expensed. The two errors are numbers 10 and 11 in the skill's list of 12 common errors to check for in journal entries.